**30 seconds to send a complete line**

A script that posts a message for another Claude Code session should prepare its data first and connect afterward. The reason is a 30-second limit: any connection that has not sent a complete line in that time is closed. This rule applies to the cross-session messaging inbox socket and was introduced in Claude Code 2.1.243.